Support tickets at a coworking desk reservation tool share a complaint: "It says I cancelled, but I never did." The developer had mapped `error=access_denied` on the Claude login callback to a message blaming the user's choice.

Sign in with Claude, a Beta Service, returns `access_denied` when someone declines the app's request, and also when they can't approve it. The value alone doesn't show which case occurred, so the app shouldn't assume a refusal.

The handling is simple. Once the callback's `state` (the random value stored for this sign-in) and `iss` (the issuer) have passed their checks, look for `error`. If it's there, stop, and tell the user that the sign-in didn't complete. In Python, with `params` as the query parameters:

```python
if "error" in params:  # for example access_denied
    raise PermissionError(params["error"])
```

A message such as "Your sign-in didn't complete" is true in both cases.